Since her team's VS Code setup gained a value for `claudeCode.claudeProcessWrapper`, Yuki's new Claude Code conversations stop to ask before most file edits and shell commands. Her `~/.claude/settings.json` still says `permissions.defaultMode` is `acceptEdits`, so she suspects the file is broken.

The file is fine. When `claudeCode.claudeProcessWrapper` is set, the Claude Code VS Code extension skips two of its usual sources for the starting permission mode, the mode that decides what Claude may do unprompted. It ignores `permissions.defaultMode` from managed settings or `~/.claude/settings.json`, and it ignores the built-in default. Such conversations begin in Manual unless one of the two remaining sources supplies a mode.

Yuki has two fixes. She can set `claudeCode.initialPermissionMode` to `acceptEdits` in her VS Code user or remote settings, or she can leave it unset and pick Accept edits from the mode indicator, which carries over to new conversations.